Two reviewers at a home-energy advice tool submit nearly identical findings. The one uploaded from a Linux laptop resolves by the next day. The other, saved with Windows PowerShell 5.1, looks fine in an editor, yet Anthropic's request stays pending.

The difference is invisible on screen. These requests are Safety Cases from Enterprise Frontier Safeguards (beta) on Claude Platform, and a response file in `review-responses/` must be plain JSON with no byte order mark. Windows PowerShell 5.1 adds that mark, so the file is invalid, Anthropic treats it as no response, and `status.type` in the Safety Case file remains `open`. Anthropic sends no notice of the invalid file. The reviewer should save the JSON without the mark and overwrite the file at the same path, within the 7 calendar days and before the Safety Case closes, because Anthropic ignores files written after a close.